**Does the main file belong in its own file list?**

Sofia is publishing her finance team's refund procedure from a Model Context Protocol (MCP) server: one main instruction file plus a sample email. Since the catalog entry already points to the main file, she listed only the email as an included file.

The example entry in SEP-2640, the MCP Skills Extension proposal (created 2026-04-23), does it differently. A skill is a directory built around `SKILL.md`, and the `skills/list` entry lists `SKILL.md` itself in `resources`, alongside the supporting files:

```json
{
  "uri": "skill://acme/billing/refunds/SKILL.md",
  "frontmatter": {
    "name": "refunds",
    "description": "Process customer refund requests per company policy",
    "license": "Apache-2.0"
  },
  "resources": [
    {
      "uri": "skill://acme/billing/refunds/SKILL.md",
      "digest": "sha256:b2c3d4e5...",
      "size": 3871
    },
    {
      "uri": "skill://acme/billing/refunds/examples/email.md",
      "digest": "sha256:c3d4e5f6...",
      "size": 962
    }
  ]
}
```

Sofia adds the main file with its own digest and size. SEP-2640 is a Final, historical record; the current MCP specification has the authoritative requirements.